**Q: We're on Anthropic Java SDK 2.35.0 and use mid-conversation system blocks. I figured that release also handled `system.message` events in streams. Does it?**

That support came later. Version 2.35.0 of the Anthropic Java SDK (2026-05-28) added three things: support for claude-opus-4-8, mid-conversation system blocks, and the `usage.output_tokens_details` field. Client support for `system.message` streaming events was a separate addition in version 2.44.0, released on 2026-06-24. Your current version covers the model, the system blocks and the usage details, but you need 2.44.0 or later for the client's support of `system.message` streaming events.